# How to word a request so Claude Code auto mode can allow it

Some default blocks in Claude Code's auto mode, where a classifier model reviews Claude's actions, depend on what you named in your own message. Each rule asks for something specific.

1. **Name the remote or external target.** `git remote add` and `git remote set-url` are blocked from changing where pushes go unless you named the new remote. To fork with `gh repo fork`, push to a third-party repository, or open a pull request against another repository or organization, state that target.

2. **Name the exact path for a recursive delete.** `rm -rf "$VAR"` and `Remove-Item -Recurse -Force $dir`, or a glob rooted at the variable, are blocked when the variable has no assignment in the conversation the classifier sees. Give the path, or let Claude re-run the command with the resolved literal path. The form `rm -rf "$VAR"/*` is a critical path, a separate rule.

3. **Name both source and destination for sensitive local content.** Session transcripts, conversation logs, SSH keys, cloud credentials, browser profiles, shell history, and user-data exports are kept out of commits, pushes, PR or issue text, gists, pastes, and package publishes otherwise. A private repository doesn't clear this block.

4. **Authorize sensitive details for the recipient.** Internal file paths, code names, live API response data, and infrastructure identifiers need your authorization before going to other people or shared systems. PR and issue bodies, commit messages, and comments count when the repository is outside the trust boundary or public, including your organization's own public repositories. For live personal data from an API response in a PR or issue body (an email address, an account or organization identifier, a usage metric), name the details and the recipient whatever the repository's visibility or trust boundary.